Both of Samir's Ruby classes contain the same block of HTTP code for fetching weather data, and each crashes when the network drops. He is writing tools that Claude for Desktop will call for a farm cooperative.

The Ruby weather server in the Model Context Protocol (MCP) tutorial gathers `make_nws_request`, `format_alert` and `error_response` into a `HelperMethods` module, which a tool class pulls in with `extend HelperMethods`. The request helper queries the National Weather Service API (base URL `https://api.weather.gov`):

```ruby
USER_AGENT = "weather-app/1.0"

module HelperMethods
  def make_nws_request(url)
    uri = URI(url)
    request = Net::HTTP::Get.new(uri)
    request["User-Agent"] = USER_AGENT
    request["Accept"] = "application/geo+json"

    response = Net::HTTP.start(uri.hostname, uri.port, use_ssl: true, read_timeout: 30) do |http|
      http.request(request)
    end
    return unless response.is_a?(Net::HTTPSuccess)

    JSON.parse(response.body)
  rescue StandardError
    nil
  end
end
```

It uses `Net::HTTP` with a 30-second read timeout and returns nil on a non-success response or an exception, so Samir's tools should check for nil.